**LLM gateways for Claude Code: the administrator's two jobs**

An LLM gateway is a proxy that an organization runs between Claude Code and the model provider. While a gateway credential from the organization is active, Claude Code uses that credential in place of the developer's personal claude.ai login.

Bringing a gateway to a whole organization is administrator work, and it has two halves. The first is deploying the gateway. The second is distributing the gateway configuration, meaning the address and the credential, to the people who run Claude Code.

On the deployment side, compatibility is a requirement. Claude Code's requests carry certain headers and fields that the gateway has to forward. Anything placed in front of the gateway matters too. Claude Code prompts contain XML-style tags and source code, which match cross-site-scripting body rules, so a web application firewall or reverse proxy can block a real session with a `403` and an HTML body even though a short curl test passes. The remedy is to exempt the gateway's `/v1/messages` path from request-body inspection. On AWS WAF the rule involved is the `CrossSiteScripting_Body` managed rule.

On the distribution side, administrators can deliver the address and credential through managed settings, device management, or an `apiKeyHelper`, and Claude Code picks them up at startup. One combination fails: managed settings that include `forceLoginMethod` or `forceLoginOrgUUID` cannot coexist with `ANTHROPIC_API_KEY`, `ANTHROPIC_AUTH_TOKEN`, or `apiKeyHelper`. To use gateway credentials, the administrator removes `forceLoginMethod`, `forceLoginOrgUUID`, and `forceLoginGatewayUrl` from managed settings. The alternative is to remove the gateway credential and use the sign-in that the managed settings require.